Signing in to other apps with Claude does not bypass single sign-on (SSO). If a Claude Team or Enterprise organization requires SSO, its users still log in to Claude through SSO, including those who use their Claude account to sign in to another app. Requiring SSO in the other app is done in that app's admin settings. The feature is in beta.